Several failed checks in the Claude Console, with the failure landing at the IAM roles, are what you see when an AWS policy is still shutting Anthropic out. The check that reports them is **Test setup**, and a run of it is how you verify a resource control policy (RCP) exception for customer-owned storage in the Enterprise Frontier Safeguards beta. Because the team managing your AWS organization's policies is often the one to make that exception, asking near the start of your setup is sensible.